**Letting a department head run smart reports without admin rights**

*Our head of sales keeps asking for usage analysis on her team. I'd rather not make her an admin of our whole Claude Enterprise organization just for that. Any alternative?*

You can delegate instead. Smart reports, the Claude Enterprise analyses of how a team uses Claude, can be opened up to specific team leads or department heads so that they run reports without becoming admins. A delegate's access is limited to the groups, departments, or cost centers assigned to them. Check who grants it, though: delegating requires a Primary Owner, an Owner, or a custom role that holds both Analytics and Identity & Access permissions. A custom role with only one of those two permissions doesn't qualify.